**Declaring `computer_toolset_20260801`**

`computer_toolset_20260801` is what a request declares to use computer use on Claude Fable 5.2. It takes the place of `computer_20251124`, the earlier tool that Claude Opus 5 accepts with its beta header. Renaming the declaration is only part of the work, as the agent loop also has to be updated for the toolset. Keeping the earlier tool leads to a 400 error from Claude Fable 5.2 on all platforms apart from Amazon Bedrock.